**We want to pause an MCP tunnel over the holidays. I figured I'd archive it now and bring it back in January. Does that work?**

It doesn't, because archiving is permanent. A call to the Claude Admin API's Archive Tunnel endpoint (`POST /v1/organizations/tunnels/{tunnel_id}/archive`, beta and deprecated) cannot be undone, and it does three more things along with archiving the tunnel:

- Each certificate on the tunnel that isn't already archived gets archived in the same operation.
- The tunnel's hostname is retired and will never be allocated again.
- The tunnel token is invalidated.

Come January, the old hostname, token and certificates would all be out of service, so leave a tunnel unarchived if you expect to need it again.